**`CreateTaskResult` (MCP Tasks extension)**

`CreateTaskResult` is what a server returns in place of a request's standard result shape to indicate that the request will be processed asynchronously. SEP-2663, the Model Context Protocol (MCP) Tasks Extension proposal created 2026-04-27, defines it in TypeScript as the intersection of `Result` and `Task`:

```typescript
// resultType: "task"
type CreateTaskResult = Result & Task;
```

A server MUST NOT send it to a client whose request did not include the `io.modelcontextprotocol/tasks` extension capability. The SEP is Final and historical, and the current specification takes precedence.